# Decision guide: which model for which job in Claude Code

**Is the work complex or multi-step?** Start with Opus. It is the recommended starting point in Claude Code for most coding and for other complex, multi-step work.

**Is the task lighter and well scoped?** Switch to Sonnet, which costs less than Opus.

**Should the change last beyond this session?** In the terminal, `/model` switches models and also saves the choice as your default. When you want a different model for the current session only, open the `/model` picker and press `s`.

**Does the session use subagents?** A subagent is a helper with its own context to which Claude delegates part of the work. A switch to Opus also applies to the subagents that inherit the session's model. For simple subagent tasks, set this in the subagent configuration:

```text
model: haiku
```

**Are you running an agent team?** An agent team is a group of Claude Code instances, called teammates. Use Sonnet for the teammates, since it balances capability and cost for coordination tasks. Model choice is one of three cost levers for a team. The other two are keeping the team small and keeping spawn prompts focused: teammates load CLAUDE.md, MCP servers, and skills automatically, but everything written in the spawn prompt adds to their context from the start.

| Work | Model |
| - | - |
| Most coding and complex, multi-step work | Opus |
| Lighter, well-scoped tasks | Sonnet |
| Agent team teammates | Sonnet |
| Simple subagent tasks | `model: haiku` |